Nine values can describe a User's organization role when Terraform reads that User from an Anthropic organization. They are "user", "developer", "billing", "admin", "claude_code_user", "owner", "primary_owner", "membership_admin" and "managed". The value appears in `role`, a read-only String that the `anthropic_organization_user` data source exposes in the Anthropic Terraform provider (source address `anthropics/anthropic`).

```hcl
output "member_role" {
  value = data.anthropic_organization_user.member.role
}
```